A unit test keeps failing in a browser extension that checks article summaries. The test expects the evidence string "The grass is green." and the diff shows two values that look identical. The second sentence of the same fixture passes.

The difference is a space. In Claude API citations, a plain text document is chunked into sentences and cited with `char_location` entries, whose `cited_text` can include trailing whitespace. For the document "The grass is green. The sky is blue.", the first sentence is returned as "The grass is green. " with `start_char_index` 0 and `end_char_index` 20. The second, "The sky is blue.", starts at character 20 and ends at 36. Indices begin at 0 and the end is exclusive, so the space between the sentences belongs to the first range.

The test can expect the space, or trim `cited_text` before comparing while leaving the indices as returned.